**`analytics.summaries.list` and `analytics.users.list` (Anthropic Python SDK, beta)**

`client.beta.organization.analytics.summaries.list(**params)` calls GET /v1/organizations/analytics/summaries and returns `SyncPageCursor[BetaAnalyticsSingleDayActivitySummary]`. Its neighbor `client.beta.organization.analytics.users.list(**params)` calls GET /v1/organizations/analytics/users and returns `SyncPageCursor[BetaAnalyticsUserActivity]`. Both are beta organization analytics methods in the Anthropic Python SDK, and they share the `SyncPageCursor` wrapper while differing in the item type inside it.

```python
summaries = client.beta.organization.analytics.summaries.list(**params)
users = client.beta.organization.analytics.users.list(**params)
```